**Letting a user chat while a long tool call is open**

*Total beginner here. I'm building a trip-planning assistant on Claude Managed Agents, and one of my tools is slow. I'd love for people to add "oh, and no red-eye flights" while it runs and get a reply. Is that possible?*

Yes, with async tools. This Managed Agents setting lets the agent keep working, and answer your messages, while its tool calls are still running. Without it, the agent does nothing else until its tool calls have results, so your user's follow-up gets no answer until then.

You have to decide up front, because a session has async tools only if it was created with them. Start a new session with async tools enabled to get this behavior.